"Create it now, fix the setting later" is the advice that a developer at a courier service gets when the safeguards option can't be selected in the new-workspace form for an internal dispatch helper. The organization has a Legacy Zero Data Retention (ZDR) arrangement with Anthropic.

That arrangement makes the advice wrong for Enterprise Frontier Safeguards (EFS), in beta on Claude Models on Google Cloud (Anthropic managed). The Claude Console doesn't let you select the **Enterprise Frontier Safeguards** card for an existing workspace on **Legacy ZDR**, so the card has to be chosen during creation. When it can't be, don't create the workspace. Check whether the organization's bucket passed **Test setup**. If it passed, contact the Anthropic account team.